An admin on an Enterprise plan switches Claude off for a Slack workspace, yet it keeps working in one channel of that workspace. The likely reason is that the channel carries its own On setting, which a switch higher up doesn't override. Returning the channel to `Inherit` makes it follow the workspace. Claude Tag names these controls `Enable Claude Tag in this channel` and `Enable Claude Tag in this workspace`, and each one, when off, stops Claude Tag in its own scope.